**The case a conversion script skipped**

A public library's catalog assistant talks to several remote tool servers. A developer writes a script that converts old request templates to the newer format, and it emits nothing for servers that never had any tool settings. A reviewer asks what those servers should become.

The templates use Claude's MCP connector (beta), which links the Messages API to remote Model Context Protocol servers. In the deprecated `mcp-client-2025-04-04` version, a server without `tool_configuration` had all of its tools enabled. When migrating to `mcp-client-2025-11-20`, the equivalent is an MCPToolset, the tool-configuration object in the `tools` array, with no `default_config` or `configs`:

```json
{
  "tools": [
    {"type": "mcp_toolset", "mcp_server_name": "example-mcp"}
  ]
}
```

The script should therefore emit this minimal toolset for each unrestricted server, copying the `name` of the `mcp_servers` entry into `mcp_server_name`. Messages API requests pass `mcp_servers` together with a matching toolset.